During a tidy-up of a crossword publisher's agent code, a reviewer notices two naming styles in the same file and proposes converting everything to camelCase for consistency.

The mix is correct for the PHP SDK's Claude Managed Agents vault and repository calls. Named method arguments are camelCase: `vaultID`, `vaultIDs`, `sessionID`, `displayName` and `authorizationToken`. Keys inside the plain `auth` and `resources` arrays are snake_case: `mcp_server_url`, `refresh_token`, `mount_path` and `authorization_token`. The repository token therefore appears both ways, as an array key when the repository is mounted and as a named argument when it is rotated.

```php
$resources = [[
    'type' => 'github_repository',
    'url' => 'https://github.com/org/repo',
    'mount_path' => '/workspace/repo',
    'authorization_token' => 'ghp_your_github_token', // array key
]];

$client->beta->sessions->resources->update(
    $repoResourceId,
    sessionID: $session->id,
    authorizationToken: 'ghp_your_new_github_token', // named argument
);
```